`agentforce-observe` belongs to the Agentforce ADLC plugin in the Claude marketplace and has two jobs. It analyzes how Agentforce agents behave in production, drawing on session traces and Data Cloud. It also manages alerts from Agent Health Monitoring, abbreviated AHM. A user querying STDM session data or Data Cloud trace records is among its triggers.